For a craft-supplies wholesaler, a developer writes a Python script that answers revenue questions and prints a readable trace of reasoning, actions and answers. Dumping the raw response makes the three hard to tell apart.

A Claude API response holds typed content blocks, so matching on `block.type` separates them. This request uses manual extended thinking (a token budget) with the beta header for interleaved thinking, which lets Claude think between tool calls. The header is deprecated on Claude Sonnet 4.6, though it works.

```python
import anthropic

client = anthropic.Anthropic()

calculator_tool = {
    "name": "calculator",
    "description": "Perform arithmetic calculations.",
    "input_schema": {
        "type": "object",
        "properties": {
            "expression": {
                "type": "string",
                "description": "The math expression to evaluate.",
            }
        },
        "required": ["expression"],
    },
}

database_tool = {
    "name": "database_query",
    "description": "Query the product database.",
    "input_schema": {
        "type": "object",
        "properties": {
            "query": {"type": "string", "description": "The database query."}
        },
        "required": ["query"],
    },
}

response = client.beta.messages.create(
    model="claude-sonnet-4-6",
    max_tokens=16000,
    thinking={"type": "enabled", "budget_tokens": 10000},
    tools=[calculator_tool, database_tool],
    messages=[
        {
            "role": "user",
            "content": "What's the total revenue if we sold 150 units of product A at $50 each?",
        }
    ],
    betas=["interleaved-thinking-2025-05-14"],
)

for block in response.content:
    match block.type:
        case "thinking":
            print(f"Thinking: {block.thinking}")
        case "tool_use":
            print(f"Tool call: {block.name}({block.input})")
        case "text":
            print(f"Response: {block.text}")
```

Each `tool_use` block carries the tool's `name` and the `input` that Claude chose.